The hard subset, a slice of eval cases chosen for their difficulty, is the wrong benchmark for a difficulty router in a Claude cost-reduction search. Such a router is meant to pass only demanding requests to the big model. When all the cases are demanding, all of them route to the big model, and the routing overhead is paid with nothing gained. The evaluation defeats itself, so routers get priced on the full traffic frame.